**Hostinger Connector auth options?**

There are two. The first is browser sign-in: the Hostinger Connector plugin for Claude Code has you sign in through your browser with OAuth the first time you use it. The second is a token: you set a `HOSTINGER_API_TOKEN`, which you get from hPanel. These are alternatives, so a token is not required if you use the browser sign-in. The plugin connects Claude to Hostinger's remote MCP server, which means there is no local server to install or run on your machine.